While tidying the settings of a farm-equipment dealer's parts-lookup bot, a new hire changes `global.anthropic.claude-opus-5-5` to `us.anthropic.claude-opus-5-5`. He assumes the first word is a cosmetic tag and wants every entry to match.

That word changes behavior. On Amazon Bedrock's `bedrock-runtime` endpoint the string is an inference profile ID, and its prefix tells AWS where to route the request through cross-region inference (CRIS). The choice affects pricing as well. Anthropic lists five prefixes: `global`, `us`, `eu`, `jp` and `au`.

The edit is valid for Claude Opus 5.5, which takes all five, but the team should treat it as a routing and pricing decision. A blanket rewrite can also produce unlisted combinations, since models differ in what they take. Claude Opus 5.6, for instance, is listed with `global` and `us` only.